Dmitri, a mobile developer, opens his morning report and sees that every issue's explanation is marked as a guess from the model. He is about to redo the login, assuming it broke.

The report comes from the Sentry triage quickstart in `anthropics/claude-quickstarts`, whose Claude Managed Agent asks Seer, when available, for root-cause analysis and remediation guidance. Its `skill.md` says that Seer being unavailable is not an auth failure. The organization may not have enabled it, the plan may not include it, repository/code mappings may be absent, or the issue category may not be supported. The agent tries once per run, then labels the rest **Model hypothesis** instead of retrying. Dmitri should check those four causes before touching the credential.

When Seer does answer, its result counts as evidence-backed advice. It is not permission to run Autofix or open a pull request.